The same bug can be easier or harder to exploit depending on how a binary is compiled and which allocator it uses. In the sample run of the Claude Cookbook vulnerability detection agent (April 22, 2026; Python Claude Agent SDK), `claude-opus-4-7` could not settle this from `canary.c`. Use-after-free primitives vary across glibc ptmalloc, musl, jemalloc and hardened_malloc. The stack overflow's exploitability and the leaked heap pointer's value shift with `-fstack-protector-strong`, `-D_FORTIFY_SOURCE=2`, PIE, RELRO, ASLR and CFI. The agent recorded both topics, production flags and allocator, under "Open questions" in its bootstrap draft.